"Introduction to agent skills", a course on Claude Academy, teaches how to pick the right Claude Code mechanism for a given use case. It compares five options: skills, CLAUDE.md, subagents, hooks, and MCP servers. Skills, the main subject of the course, are guidance written once that Claude Code reads automatically when a request matches.